Two unsuccessful attempts to revoke a leaked Claude Enterprise MCP tunnel token mean it is time to respond to a compromised MCP tunnel. Each attempt is made by an Owner or Primary Owner on the tunnel's page, who identifies the token by matching its partial value in the **Setup tokens** or **Connect tokens** list. Note that clusters and hosts on a revoked connect token stay disconnected until they get a replacement. The control itself is **Revoke**, inside the token's three-dot menu.